**Members keep getting asked to sign in. How do I find out why?**

*Hi! One of our analysts says Claude for Government prompts her to sign in far more often than I thought we'd configured. I don't remember setting anything that strict. Where do I even look?*

Start by finding which level set her two session limits: **Session idle timeout** (how long she can be inactive before sign-out) and **Maximum session length** (how long she can stay signed in even while active). A level other than yours may have shortened one of them.

Open the **Config** page in the admin portal, select **Compare config across levels**, and choose her as the member. You'll see the value at each level along with the one that actually applies to her. These two settings aren't the only possible reasons for a sign-in prompt.